Three people on Anika's engineering team reported the same message in one week when asking Claude Code to use their browsers: "Browser extension is not connected". As team lead, she assumed one problem explained all of them.

The message in Claude Code's Chrome integration has three possible causes, so each teammate could face a different one:

- The Claude in Chrome extension isn't installed and running in Chrome.
- The extension is signed in to a different claude.ai account or organization than Claude Code.
- The organization's IP allowlist, its list of permitted network addresses, rejects the connection to `bridge.claudeusercontent.com`.

Anika can sort the reports by asking each person whether the extension is installed and running, whether both sign-ins match in account and organization, and whether IP allowlisting applies to them.